A high school vice principal spends part of every day on individual calendar entries: booking a parent meeting, calling off a hallway duty, moving a department check-in, answering invitations, and adding a video link for a remote tutor. He wants to know which of these a Claude add-on actually has tools for.

The Reclaim.ai listing in the Claude marketplace names six tools concerning calendar events: `add_event`, `cancel_event`, `reschedule_event`, `change_rsvp`, `get_event_details` and `add_video_conference`. It also lists `get_pending_changes` and `apply_changes`. Those last two sit alongside the listing's statement that all calendar changes are drafted for review before being applied. Reclaim.ai supports Microsoft Outlook and Google Calendar, according to the same listing.